**Questions and answers: gaps in test evidence under `modernize-verify`**

These questions concern `/code-modernization:modernize-verify`, the command of the Code Modernization plugin for Claude Code that judges each modernized module PROVEN, PARTLY PROVEN or NOT PROVEN. `$system` is the name of the system under verification.

*A P0 rule shows as "named, not run". Is removing the skip marker enough?*
No. That status means only a skipped, pending or failing test names the business rule. The test pinning the rule must actually run and pass, and its result file must be kept. Dropping a skip marker without that run proves nothing. Once the test passes, the command is run again.

*No test names a P0 rule. Can its id just be added to an existing test?*
An added id alone proves nothing either. A test that pins the rule has to be written or enabled, has to pass, and has to leave a result file before the next verification run.

*What happens when the baseline was typed by hand?*
The command sends the user to `/code-modernization:modernize-uplift $system`, whose Step 4 measures the baseline again.

*And a silent delta that no test names?*
It goes to the same place. Running `/code-modernization:modernize-uplift $system` gives that delta a characterization test.

*Some test files were removed or changed. Will Claude put them back?*
The command tells Claude never to undo such changes. Removed or changed test files are left for a person to review.